agent-wallet-policy is a skill in the Circle Skills plugin, available in the Claude marketplace, that views the spending policy on a Circle agent wallet. It works through the `circle` CLI, a command-line tool, and shows USDC caps at four levels: per-transaction, daily, weekly and monthly. According to its description, it should be used when a user wants to inspect the current limits.